The logs of a storefront agent on `claude-opus-5-6` show a new checkout page going live at 10:02 and its load test finishing at 10:07. The developer had moved the test to async tools on the Claude Messages API, answering the call at once with `status: "running"` and delivering the real `tool_result` later.

That order is possible because Claude keeps working while an async call runs. It can reach a risky tool, such as a deploy, refund or payment, before a pending check or approval has passed. The fix belongs in the application, which should refuse the call until its own records show the pass:

```python
def deploy_checkout(build_id):
    if not load_tests.passed(build_id):  # the application's own records
        return "failed", "No passed load test for this build."
    return release(build_id)
```

On refusal, the application answers Claude's call with a `tool_result` whose `status` is `"failed"`.